A marketing agency built a dashboard on the Plugins API that shows which version of each member-owned plugin is live. The code takes the newest version and labels it "in use", and it reads the plugin's scan result to flag updates that failed. One morning the dashboard shows a version that the member says hasn't reached them.

Both shortcuts need updating after a change announced on January 7, 2027. Git-synced updates to member-owned plugins can now wait for their content scan while the member keeps the version they already have. The newest version and the served version, meaning the one the member actually gets, can therefore differ. The developer should revise any Plugins API code that treats the newest version as served, along with code that looks for failed updates in the plugin's scan result. The change reaches organizations gradually, so it may appear in one before another.